Operators of a Java parking-appeals assistant configure it with JVM system properties, while developers export shell variables. The code sets no Claude credential, and the team wants to know which source counts.

```java
AnthropicClient client = AnthropicOkHttpClient.builder()
    .fromEnv()
    .build();
```

For `fromEnv()` in Java SDK v3, the system properties `anthropic.apiKey` and `anthropic.authToken` count as the environment. With nothing set on the builder, it uses the first of these that it finds:

1. `ANTHROPIC_API_KEY`
2. `ANTHROPIC_AUTH_TOKEN`
3. `ANTHROPIC_PROFILE`
4. the workload identity federation variables
5. the active profile on disk

If both a key and a token are set, the key comes first and a single warning is written to `System.err`. An empty key or token, in either a variable or a property, counts as unset.